A veterinary-clinic software vendor sends its appointment agent the description of every action that any clinic might need, from lab orders to pharmacy refills. The agent still uses the same two actions all day, but each run costs more than it did last quarter.

Loaded tool definitions, the descriptions that tell the model what it can call, cost money even when the model ignores them. Anthropic measured this on August 19, 2026, with a 20-issue triage job on Claude Sonnet 5 and prompt caching on. With every definition loaded, a run cost $0.55 at 7 tools and $1.02 at 502, nearly double. No run called an added catalog tool, so the increase is the cost of carrying unused definitions.

The vendor can keep the two everyday tools loaded and mark the rest `defer_loading` behind tool search, which cost $0.55 to $0.56 per run in that test.